**Can Claude put a static site live through Porkbun's plugin, or does it stop at domains and DNS?**

It goes further than domains and DNS. The Porkbun MCP server, which is the official Porkbun plugin in the Claude marketplace, lets an assistant provision and deploy Secure Static Hosting, Porkbun's static hosting service. Both steps are covered: setting the hosting up and deploying to it. The same server also lets the assistant subscribe to webhooks, and the listing specifies that these webhooks are signed. Hosting and webhooks sit alongside the plugin's domain, DNS, DNSSEC and SSL functions, and all of them are reached from the assistant through the Porkbun v3 API.